Information kiosks in a botanical garden get a software update only once per season, when a technician visits. Their plant-identification feature sends photos to Claude Opus 5, and the developer worries that the model could be switched off between visits. His workaround is a weekly test call, which would reveal the problem only after visitors had already hit it.

Anthropic publishes this ahead of time on the Claude Platform "Model deprecations" page, https://platform.claude.com/docs/en/about-claude/model-deprecations. It gives the lifecycle status and the retirement commitments for every Claude model. Claude Opus 5 has the status Active (legacy): it is still available, and its retirement comes not sooner than July 24, 2027. That date is an earliest bound, not a scheduled shutdown. He can check the page before each technician visit and plan a move to Claude Opus 5.6, the current Opus model, which Anthropic suggests considering.